**Is Quantium keeping what it learned from rolling out Claude in-house, or do clients see any of it?**

Clients see it, according to Adam Driussi, Quantium's Co-founder and CEO. In Anthropic's case study, he said the data analytics and AI consultancy was taking the practical insights from its own AI transformation with Claude to its enterprise clients globally. The aim he gave was to help those clients move beyond AI experimentation and create genuine competitive advantage, which he said will determine which businesses thrive in the coming decade. Driussi also said Claude had fundamentally changed how Quantium approaches complex problems.